A hospital-supply distributor wants its operations dashboard to show the ten most recent builds of a purchasing plugin, newest on top. The developer planned to fetch the full history and sort it by date. The Claude Enterprise Plugins API makes that sort unnecessary.

`GET /v1/organizations/plugins/{plugin_id}/versions` lists a plugin's versions, each an immutable snapshot from one upload, ordered by `created_at` descending. The first item is therefore the version that the plugin's `latest_version_id` identifies. The `limit` parameter accepts 1 to 1,000, so the first page of a request with `limit` set to 10 supplies the dashboard's rows.

The call needs an Enterprise Admin API key with the `read:plugins` scope. The top row is the latest version, which is not necessarily the one that members use. To mark that one, read the plugin's `served_version_id` and match it against the listed IDs.